An expense-tracking app extracts amounts from receipts by requiring Claude to call a `record_expense` tool on every request. On Claude Opus 5.5, the Claude API now rejects those requests with a 400.

The app forces the call through `tool_choice`. Types `any` and `tool` return a 400 on Claude Fable 5.2, Mythos 5.2, Fable 5.1, Mythos 5.1, Opus 5.6, Opus 5.5, Sonnet 5.6 and Sonnet 5.5. The developer switches to automatic choice:

```json
{"tool_choice": {"type": "auto"}}
```

She then names the tool in the prompt, for example "Call record_expense with the receipt's details." Adding `strict: true` makes the tool's arguments valid against its schema. Structured outputs are the other supported route, and they suit this app if the forced tool call existed only to get the receipt data back in a fixed shape.